**We run Go, Java and C# services against Managed Agents memory stores. How do I tell which beta header each one sends?**

Check the installed Claude SDK version in each service. As of July 2, 2026, these releases sent `agent-memory-2026-07-22` on all Claude Managed Agents memory store calls, where `managed-agents-2026-04-01` had been used before:

| SDK | Version |
|---|---|
| Go | 1.56.0 |
| Java | 2.48.0 |
| C# | 12.35.0 |
| Python | 0.116.0 |
| TypeScript | 0.110.0 |
| Ruby | 1.55.0 |
| PHP | 0.36.0 |
| CLI | 1.16.0 |

Also search your own code for explicit `betas` values on memory store calls. Where one names `managed-agents-2026-04-01`, swap it for `agent-memory-2026-07-22`, because sending both headers to a memory store endpoint returns a `400` error.